An administrator at a furniture manufacturer needs her OAuth authorization server to verify signatures from the company's self-hosted Claude Managed Agents deployment. She plans to download the keys once and cache them for a day.

A day is too long for workload authorization grants, the JWTs that the deployment signs and trades for access tokens. She starts by getting two things from the deployment's operator: the deployment's issuer URL and the key set at its `jwks_uri`. Her server then trusts both for grants.

Upkeep depends on how the keys are loaded. A fetched key set is kept for 5 minutes at most. A pasted key set is replaced at once with each whole new set. If she has registered a client that holds the pasted keys, the replacement has to happen in that client too.